# Review comments on a Claude Tag pilot plan

A colleague drafted a plan for piloting Claude Tag (Claude in Slack, on Team and Enterprise plans) in one channel. Each quoted line is followed by the reviewer's comment.

> Connect GitHub during setup so the repositories are ready at launch.

That step only installs the Claude GitHub App. Add a task to grant repositories afterward on the Claude Tag admin page, choosing among all of Slack, a workspace, or a channel.

> Grant every repository for all of Slack, then trim the list per channel.

Trimming won't work. A bundle (a named set of access) bound to a workspace or channel can only add repositories, so the wide grant is a floor for everything beneath it. The true upper limit is the repository selection of the Claude GitHub App installation on github.com.

> Paste keys for all our tools in one sitting; only the pilot channel will see them.

A service's first key is on in every channel once saved in the `Claude’s connectors` tab under `Claude’s access`. Go one tool at a time, end to end: create Claude Tag's email address, invite it with only the access it needs, create an API key as Claude Tag, then add the key.

> Leave the Launch step's defaults alone.

`Let members know they can now tag Claude` defaults to on and makes Claude Tag DM each member. The messages aren't billed, but switch it off until the pilot is running well and we want wider adoption. The toggle is absent if a whole Enterprise Grid was paired.

> Only people with Claude accounts can use it anyway.

Not by default. With `Anyone in your connected Slack workspaces`, everyone in the workspace can use it in channels without an account, as can the other company's people in a Slack Connect channel where it answers.